`cma-server listening` must appear in the log of every self-hosted Claude Managed Agents server after the restart that ends setup for workload authorization grants (beta, OAuth access tokens obtained per agent). It isn't sufficient alone. Each server also has to log `workload authorization grants are signed` and the list you configured in `mcp.allowed_hostnames`.